Multilingual support is Claude's ability to read input and write output in languages other than English. It is available on every Claude model, so a developer building on Claude Platform does not have to pick a particular model just to work in Spanish, Japanese or Arabic. Model IDs such as `claude-fable-5-2`, `claude-opus-5-6`, `claude-sonnet-5-6` and `claude-haiku-5-5` all have it. Availability does not mean equal results everywhere, because performance varies by language.